Code Review, Claude Code's pull request review feature, became quicker between its research preview and its general availability on October 15, 2026. Anthropic said that most reviews finished about 3x faster than they had during the preview. In minutes, the company put the change as a drop from about 20 minutes to 6-10 minutes. The claim covers most reviews, not every one.